A podcast-hosting company is rewriting the small service that receives Anthropic's alerts about its organization. For the week of the rewrite, a developer proposes having the old URL return errors until the new code ships.

Organization webhooks, in beta on the Claude API, have a proper switch. Send this body to `POST /v1/organizations/webhooks/{webhook_endpoint_id}` with the `anthropic-beta: webhooks-2026-10-07` header:

```json
{"state": "disabled"}
```

Deleting the endpoint also stops deliveries, which suits a URL that is being retired. To resume, update the endpoint again:

```json
{"state": "enabled"}
```

That same request revives an endpoint that Anthropic disabled automatically, which is what repeated errors would have caused, since endpoints whose deliveries keep failing get disabled. Events skipped during the pause are never sent, so the team should check its keys and buckets directly after turning the endpoint back on.